**Q: Could our TLS-inspecting proxy be the reason Claude Code claims our organization disabled fast mode? It's enabled in our settings.**

Yes. On the Anthropic API, Claude Code checks fast mode availability with a request to `api.anthropic.com` before offering the feature. A proxy can intercept that check and reply with a page of its own, such as a TLS-inspecting proxy returning an HTTP 200 block page. Claude Code interprets that page as an answer that your organization has fast mode off, and `/fast` shows "Fast mode has been disabled by your organization."

The remedy is `CLAUDE_CODE_SKIP_FAST_MODE_ORG_CHECK=1`, which skips the check entirely. Don't reach for `CLAUDE_CODE_SKIP_FAST_MODE_NETWORK_ERRORS`, because it doesn't apply when a proxy intercepts the check this way.